**Q: IT says they rolled out Microsoft 365 for Claude Desktop at my company. I'm new to all this. What do I click to start using it?**

Each person signs in for themselves once the administrator has deployed the remote Microsoft 365 connector configuration to Claude Desktop on 3P. Open **Plugins** in Claude Desktop, look under **From your organization**, and select **Add** next to Microsoft 365.

Your browser then opens your organization's Microsoft tenant sign-in page. After you consent there, the connector is ready to use in conversations. It is the Anthropic-hosted connector that gives Claude access to your organization's Outlook, OneDrive, SharePoint, and Teams data.